Two California appeal deadlines appear in the plausibility bands, or rough checking ranges, of Anthropic's legal-clinic plugin. A civil notice of appeal is put at about 60 days after notice of entry under CRC 8.104, and the triggering event (notice served vs. mailed) has to be confirmed. A small claims appeal is put at about 30 days after the clerk mails notice of entry under CCP § 116.710, with a note of limited de novo scope.